**Sending identical history after a restart**

A harness can restart, rebuild a compacted conversation from a store that still contains the old thinking, and send history that differs from before. On Claude Opus 5.5 and other models with preserved thinking, the Claude API checks thinking blocks against the messages preceding them, so the bytes have to stay the same between requests. For client-side compaction that keeps a verbatim tail, the fix is a fixed rule: omit thinking from each assistant turn older than the compaction boundary. A recorded marker lets the rebuilding harness reproduce this deterministic strip.